The `model` query parameter of the Claude Rate Limits API, which returns only the entry containing a given model ID or alias, is supported on one endpoint: `/v1/organizations/rate_limits`, the organization endpoint. The workspace endpoint, `/v1/organizations/workspaces/{workspace_id}/rate_limits`, doesn't accept it. In the Python SDK, `model` therefore belongs on `client.organization.rate_limits.list()` and not on `client.organization.workspaces.rate_limits.list()`.